**What do the buttons on Cowork's web fetch prompt do?**

*Specifically: does Deny kill the task?*

No. In a Cowork task that runs on your computer, **Deny** means that Claude doesn't fetch this link and continues without the page. The prompt can show up to three choices:

- **Allow once**: Claude fetches this link.
- **Allow all for this website**: Claude fetches this link and later links to the same host name in this task, until Claude Desktop restarts. Some prompts don't have this button.
- **Deny**: Claude skips the link and carries on.

Check the full address shown in the prompt before you choose. These options describe the latest version of Claude Desktop. Earlier versions and cloud tasks can differ, and not every account has this prompt.